**Retyping the same command on a train**

Mateo, a mobile app contractor on a client's Team plan, opened his laptop in a tunnel. He kept retyping the command that would let him continue from his phone, and each attempt returned "Couldn't verify your organization's policy for remote control".

Claude Code (v2.1.281 and later) keeps Remote Control, its link between a local session and claude.ai/code or the Claude mobile app, off until it can confirm that the organization allows it. The steps go in this order:

1. Restore the network connection.
2. Restart Claude Code if the message says to.
3. Run `/remote-control`, or run the command that failed once more.

If the message keeps returning, run:

```bash
claude doctor
```

The `Organization policy` line in its output says why the policy didn't load.